**Q: I've been building with the Atomic Agents framework for a while, and a teammate told me the Atomic Agents plugin in the Claude marketplace is basically just a code reviewer. Is that accurate?**

No, that undersells it. Code review is one of four areas that the Atomic Agents plugin covers with specialized agents. According to its marketplace listing, the plugin includes specialized agents for schema design, for architecture planning, for code review, and for tool development. Your teammate named one of the four and missed the agents for designing schemas, planning an architecture and developing tools. All of them belong to what the listing calls a comprehensive development workflow for building AI agents with the Atomic Agents framework.